**Our system prompt includes the current time, so it differs on every Claude API call. Does that matter for thinking we keep after compaction?**

It does. On models with preserved thinking, which check earlier thinking blocks against the conversation that produced them, kept thinking stays valid only while `system` and `tools` hold steady. They must match in three places: the requests that produced the thinking, the compaction request, and the requests that come afterward. A `system` value with a changing timestamp doesn't meet that condition. There is one exception, and it concerns tools: a tool marked `defer_loading: true` that nothing has referenced doesn't count toward the rule. This applies to the compaction beta (header `compact-2026-09-04`) on supported models such as `claude-opus-5-5`.